The gateway at Ingrid's architecture firm exposes Claude under the name `my-proxy-model`. She chose that name on purpose for her drawing-export scripts, and she has been discarding Claude Code's stderr to hide a notice that it doesn't know the model.

A `modelOverrides` entry in a Claude Code settings file removes the notice properly by telling Claude Code which model the custom ID stands for. The Anthropic model ID is the key, and the custom ID, such as an LLM gateway alias, is the value:

```json
{
  "modelOverrides": {
    "claude-opus-4-6": "my-proxy-model"
  }
}
```

The key has to be an Anthropic model ID like `claude-opus-4-6`, not a family alias such as `opus`. With this entry in place, Claude Code treats `my-proxy-model` as `claude-opus-4-6` and stops writing the `[claude-code:unrecognized_model]` line, so Ingrid can keep her stderr output.